The two lowest effort levels of Claude Fable 5.2, `low` and `medium`, raise the chance of a turn ending early on long, multistep tasks. Effort is the parameter that controls thinking depth. An early ending takes recognizable forms: the model lists what remains to be done, offers to continue, or stops at an ordinary obstacle. Claude Fable 5.2 sometimes does this on long tasks in general, and these two levels are where it happens more often.